Priya maintains a payments service and keeps a second monitor open on her CI dashboard. Whenever a build breaks, she copies the failure message and pastes it into Claude Code by hand. She wants Claude to hear about the failure without her acting as the courier.

A Claude Code channel removes that step. It is an MCP (Model Context Protocol) server that pushes events into a running Claude Code session. Webhooks, alerts and chat messages all qualify, so Claude can react to things that happen outside the terminal, such as Priya's failed build.

Two conditions apply. Channels are in research preview. On a Team or Enterprise plan, the organization has to enable channels explicitly, so if Priya's company is on one of those plans, that has to happen before she can use one.